A four-question form sent to an ambiguous prospect loses the lead, which Anthropic's Small Business plugin calls "the exact opposite of the point." Claude is therefore told to ask a single question, chosen because its answer settles how the inquiry gets sorted. Asking whether a job is for a commercial building or a house is the illustration given. This one-question pattern is how the plugin's speed-to-lead skill replies to inquiries in its Unclear bucket.